Gabriel generates his agency's proxy configuration with a script that capitalizes every identifier for consistency. After a deployment, requests to Claude for Government start failing with HTTP 400 and the error code `tenant_restriction_header_invalid`.

The cause is the format of the tenant IDs in the `Anthropic-Allowed-Tenant-Ids` header, which carries the allowlist for tenant restrictions. A Claude for Government tenant ID has the form `umb_` followed by a lowercase UUID with dashes. The `umb_` prefix is optional in the header, so an ID works with or without it. The casing is strict: an uppercase or mixed-case UUID is rejected as invalid. A correctly formed value looks like this:

```text
Anthropic-Allowed-Tenant-Ids: umb_00000000-0000-4000-8000-000000000000
```

Gabriel changes the script so that it keeps the letters in each UUID lowercase and leaves the dashes in place.